**Tempted to reassign the middleware on my Anthropic Python client right before one call and restore it afterward. Is there a cleaner way?**

Leave the client alone and call `with_middleware()` on it. Middleware is code that the SDK runs around each HTTP request and response, and this method adds some for a single call:

```python
message = client.with_middleware(extra).messages.create(
    model="claude-opus-5-6",
    max_tokens=1024,
    messages=[{"role": "user", "content": "Hello, Claude"}],
)
```

Here `extra` is a middleware function you wrote. The method hands back a copy of the client, so there is nothing to restore. In that copy, the middleware already registered on `client` comes first and `extra` comes last. Never close the copy: it uses the same HTTP client as the original.